**Q: I'm new to this. What does the launcher script for Claude Code's process wrapper actually have to look like?**

It is an executable script at an absolute path, such as `/opt/corp/launcher`. When `CLAUDE_CODE_PROCESS_WRAPPER` points at it, Claude Code runs the script with the full Claude Code command as its arguments. The script does your organization's setup and must end with `exec "$@"`, which replaces the script with Claude Code:

```bash
#!/bin/sh
# Your organization's setup: enter the sandbox, apply
# network controls, or inject credentials.
exec "$@"
```

Make it executable with `chmod +x`. A launcher that forks a child and exits instead leaves an orphaned process that the background service can't track. The variable needs Claude Code v2.1.208 or later, and Windows ignores it because it doesn't support `exec`.